**What error should my code expect from the Claude Messages API if our security team switches the encryption key off during a drill?**

Expect a 400 error with the code `cmek_key_disabled`. Messages API requests return it in any workspace that uses a customer-managed encryption key (CMEK) while that key is disabled.

During the drill, allow for a delay. Disabling can take up to 1 hour to apply, and requests in flight during that hour might still succeed, so the error may not show up right away.

The fix is in your key management service: re-enable the key. Requests that failed while it was disabled aren't retried for you, so resend the ones you need. Handle this code separately from `cmek_key_unreachable`, a retryable 503 error returned when Anthropic can't reach the key.